There are two valid ways to create a Claude Managed Agents (beta) session that has no async tools. You can leave the `async_tools` field out of the request entirely, or you can give it the value `{"type": "disabled"}`. The response reports `{"type": "disabled"}` in both cases. A null value is not a third way, and a request with this field gets a 400:

```json
"async_tools": null
```